**Consent tracking in integration-management**

The `integration-management` skill in Anthropic's claude-for-legal repository keeps two consent lists in its tracker, `required_consents` and `desired_consents`. An entry is marked `required_consent: true` when the consent is named in the Required Consents schedule of the purchase agreement (PA), and only those entries carry a PA deadline. A status field has six possible values.

```yaml
required_consent: true        # true = named in PA Required Consents schedule
pa_deadline: "[YYYY-MM-DD]"   # only for required_consent: true
status: "[not_started / outreach_sent / in_negotiation / obtained / waived / refused]"
```